"Reset for free" is the option, listed under Limit resets, that applies a Fable limit reset from the Claude Fable 5.2 launch offers on an eligible paid Claude plan. Selecting it restores usage spent on Fable models right away. There is no need to reach a limit first, because a reset can be used at any time before it expires. The choice is final, though: once a reset has been used, it can't be undone.